`BetaRefusalFallbackHandler` is a beta type in the `Anthropic.Helpers` namespace of the Anthropic C# SDK. It provides refusal fallback from the client: it is added to `Handlers`, and its `Fallbacks` list names the fallback models. State for each conversation comes from `BetaFallbackState.Create()`, and a `using` block around `fallbackState.Use()` sets the scope in which that state applies.

```csharp
var client = new AnthropicClient { Handlers = [new BetaRefusalFallbackHandler { Fallbacks = [new("claude-opus-4-8")] }] };
var fallbackState = BetaFallbackState.Create();
using (fallbackState.Use()) { ... }
```